**Decision guide: what to do with a `render_citation_page` result**

In Anthropic's Claude for Financial Advisors plugin, `render_citation_page` is the CAIS tool that returns the pages behind a citation. Its output is a list named `pages`, in which each entry pairs a `page_num` with a JPEG held in `image_base64`. By the plugin's account a single page has run to about two million characters, more than a client may pass on whole, so what Claude does next depends on what arrived.

| What happened | What the plugin tells Claude to do |
| :-- | :-- |
| Every page came back whole and can be shown or saved | Show it, or save each page as a `.jpg` beside the document, named for the document and page, and link to it. State the document and page. |
| The result was cut short | Use the fallback. |
| CAIS returned an error | Use the fallback. |
| There is no way to show the page or to save it from the result itself | Use the fallback. |

**Which ways of saving are allowed?** The only one is a tool that writes the file directly from the result. Claude must never retype `image_base64`, since a retyped copy comes out corrupt and a page can be two million characters long.

**What is the fallback?** Claude names in one sentence which problem occurred. It then gives the citation as the document carries it, along with the session link to the CAISey thread, where CAIS shows the thread with its citations.

**What may stay on disk?** Claude is to leave no file beside the document that it could not open as the page.